**Every month-end our finance team runs out of Claude Enterprise usage and I end up approving emergency increases. Is there a better pattern?**

Plan for the spike in advance. For a group with spiky work, such as month-end analyses or seasonal load, Claude Enterprise gives you two options. You can set a higher group cap, which is the per-member limit that everyone in the group inherits. Or you can set per-member overrides, which are individual limits, for the period of the spike and remove them afterward. Either one replaces the repeated emergency approvals. Caps can be changed freely and each change applies from that point on, so adding and removing overrides around month-end is workable.